**Q: Where does claude-for-legal's /demand-intake save its output, and how is the folder named?**

Each demand gets a slug, a short identifier built from the demand type, a short form of the counterparty's name, and the year and month:

```
[type]-[counterparty-short]-[yyyy-mm]
```

The skill confirms that the slug is unique within `~/.claude/plugins/config/claude-for-legal/litigation-legal/demand-letters/` and then writes the intake into a folder of that name:

```
~/.claude/plugins/config/claude-for-legal/litigation-legal/demand-letters/[slug]/intake.md
```

That intake.md file is what the demand-draft skill of the litigation-legal plugin reads. You pass the same slug when you run `/litigation-legal:demand-draft [slug]`.